Comparing the average gap to the TTL (the prompt cache's time to live) is a pitfall when estimating Claude API cache hit rate, because it ignores burstiness. Two methods beat it. With logged timestamps, a TTL walk sorts them and counts a hit whenever the gap to the previous request is <= TTL. With aggregate volume only, the Poisson approximation `1 - e^(-lambda·TTL)` applies, where lambda is requests per second.